`--print` and the Agent SDK are the routes to scripting and automation on the Claude Code CLI side. The Claude Desktop Code tab has no equivalent, since scripting and automation are not available there. Recurring work is a separate case that both interfaces cover: the CLI relies on cron jobs or CI pipelines, and Desktop has scheduled tasks.